A host embedding the commerce-agents shopping agent gets three things back from each turn: the reply in `result.text`, a list of `{"component": ..., "payload": ...}` entries to render in `result.ui`, and the tool names, ordered as called, in `result.tool_calls`. Producing them takes options built with the host's backend (the mock store is used if none is given), an open `ClaudeSDKClient`, and one awaited call. The helpers come from `shopping_agent_sdk`:

```python
options, toolset = make_options(backend=MyStorefrontBackend())   # backend defaults to the mock
async with ClaudeSDKClient(options=options) as client:
    result = await run_turn(client, "I need a tent for two people", toolset=toolset)
    result.text
    result.ui
    result.tool_calls
```